Almost every row in Daniel's results sheet says 6. He runs a tutoring service and has an AI model score the practice problems that his prompt generates, asking only for a number from 1 to 10. Excellent problems and sloppy ones land in the same place.

His setup is a model grader, an AI model that evaluates another output, and the fix lies in what he requests from it. Claude Academy's course on Claude with Google Cloud's Vertex AI advises asking for more than just a score: request strengths, weaknesses and reasoning alongside the number. This prevents the grading model from defaulting to middling scores like 6 and forces a more thoughtful evaluation. Daniel rewrites his grading prompt so that each practice problem gets its key strengths, its areas for improvement, a concise explanation and the score.